**Reference card: `stop_reason` handling for Claude tools with eager input streaming**

A streamed Claude API response ends with a `stop_reason`. When a user-defined tool sets `eager_input_streaming: true`, that value decides whether the tool's input can be trusted to be complete. The option makes the API send input fragments (`partial_json`, carried in `input_json_delta` events) as they are generated, without buffering them first. The accumulated text can therefore be faulty in two ways: it can stop partway through a parameter because the response reached `max_tokens`, or it can be invalid JSON as generated.

Only one stop reason permits execution:

| `stop_reason` | Run tools? | Next step |
| --- | --- | --- |
| `tool_use` | Yes, after schema validation | Send the tool results |
| `max_tokens` | No | Retry with a higher `max_tokens` |
| `model_context_window_exceeded` | No | Shorten the conversation |
| `refusal` | No | Stop |
| `schema_enforcement_failed` | No | Stop |
| `pause_turn` | No | Continue the turn |

The rule is strict because any stop other than `tool_use` can end a `tool_use` block in the middle of its input. Parsing rarely exposes such a cut, since a truncated input usually still yields a valid partial object. Consider a `write_file` call with `path` and `contents`: if generation ends halfway through `contents`, both keys can be present and both can be strings, yet the file is incomplete. The `stop_reason` test is the check that catches this case.

The two length-related rows need different remedies. A larger `max_tokens` answers the first, while the second calls for less conversation.